**Q: As a developer evaluating Claude Desktop on 3P, what can I plug into it, and what coding features come along?**

Claude Desktop on third-party (3P), the mode that routes inference through a provider your organization configures, supports a range of connectors and extensions: the Microsoft 365 and GitHub connectors, local MCP, remote MCP, skills, plugins and hooks, and plugin marketplaces. Both local and remote MCP are covered, so you aren't limited to one kind. On the coding side, the features are Code itself, Auto mode in Code, Fast mode in Code, SSH remote Code sessions, and the iOS Simulator. Some features on 3P have limits or need setup before they work.